Sample input objects can show Claude how a tool should be called, and the Claude API accepts them in a tool definition's `input_examples` property. Whether a tool can carry them depends on where it runs. Tools your application executes generally can: that covers the ones you define and client tools with an Anthropic-defined schema, apart from the computer use toolset (`computer_toolset_20260801`), the browser use toolset (`browser_toolset_20260801`), and the wait tool (`wait_20261101`). Tools that Anthropic runs on its own infrastructure, called server tools, can't take example inputs.